Stargazers using Linnea's iPad and Mac observing journal will tap a button to have Claude tidy their notes on a night's session. She would like the app to reach Claude from the device and is uneasy about putting a secret inside something she ships.

For an iOS or macOS app, the Claude Platform method is App Attest. It lets the app call Claude straight from the device, using a short-lived access token, so Linnea has no key to create, copy, or rotate. She starts by registering the app for App Attest.

Its reach is specific: Messages and token counting, in one workspace of her organization. The journal only sends messages and counts tokens, so that covers it. App Attest applies to iOS and macOS apps only; a future browser version of the journal would be a separate case.